# Design note: menus and pickers for a TypeScript Agent SDK front end

This note covers three interface elements of an application built on the Claude Agent SDK for TypeScript and the SDK types behind them.

**Command palette.** Rows come from `SlashCommand` objects, which always have `name`, `description` and `argumentHint`, and may have `aliases` and `builtin`. The palette shows a "built-in" badge only when `builtin` is `true`, which marks a command that belongs to Claude Code and runs when the user types `/name`. Commands from a user, project, plugin or MCP server lack the field, and so does a bundled command that one of those has replaced by name. The badge depends on Agent SDK v0.3.277 or later.

**Model menu.** Each entry is a `ModelInfo`. The menu displays `displayName` and `description`, and stores `value`, the identifier used in API calls. Where `resolvedModel` is present (Claude Code v2.1.197 or later), it appears as a subtitle, so the `haiku` alias shows `claude-haiku-5-5`. Controls follow the optional capability fields:

```typescript
function controls(m: ModelInfo) {
  return {
    effort: m.supportsEffort ? m.supportedEffortLevels ?? [] : [],
    adaptiveThinking: m.supportsAdaptiveThinking === true,
    fast: m.supportsFastMode === true,
    auto: m.supportsAutoMode === true,
  };
}
```

Effort entries are drawn from `"low"`, `"medium"`, `"high"`, `"xhigh"` and `"max"`. Adaptive thinking means that Claude chooses when and how much to think.

**Role picker.** The `ShowOnboardingRolePicker` tool returns a `ShowOnboardingRolePickerOutput`, and the interface keeps its three states separate. A chip selection or a typed answer arrives as `role`, closing the picker arrives as `dismissed: true`, and `{}` signals an approved call with no role chosen.